A Python developer who wants Claude's answer as a validated object defines the fields in a Pydantic model and lets the Claude Python SDK handle the schema:

```python
from anthropic import Anthropic
from pydantic import BaseModel


class ContactInfo(BaseModel):
    name: str
    plan_interest: str
    demo_requested: bool


client = Anthropic()

response = client.messages.parse(
    model="claude-opus-5-6",
    max_tokens=1024,
    messages=[
        {
            "role": "user",
            "content": "John Smith is interested in our Enterprise plan and wants a demo.",
        }
    ],
    output_format=ContactInfo,
)

print(response.parsed_output)
```

Here `response.parsed_output` holds a `ContactInfo` instance. To produce it, the SDK transforms the Pydantic schema, transmits it in `output_config.format`, and validates the reply. Passing a model as `output_format` to `client.messages.parse()` is the recommended Python route to JSON outputs.